**Q: Just confirming before I roll this out: the Common Room call-prep skill asks before writing post-call updates, yes?**

Yes. The call-prep skill in the Common Room plugin states that nothing is written without the seller's approval. After a call, it proposes updates grouped by record, covering attendee activities, a note on the organization and role tags, and it takes one approval per group. It writes what was approved and then reports what was written and anything that was rejected, with the reason. To finish, it offers two next steps: a follow-up email through the plugin's compose-outreach skill, or adding the attendees to a segment.